**A passing check that is reported as failed**

An automatic control in the Claude Compliance API security posture results can have a check that passes while its `status` and `rating` both read `failed` and its `attestation` is `null`. A manual control can show those same three values. The cause is an attestation in effect that the response never displays. Where the automatic check already fails, that attestation changes nothing visible: the status remains the check's own, with a `failed` rating. The hidden attestation has the value Failed, written `control_failed`.